**Letting Claude run commands, execute code and change files**

Three Messages API tools cover hands-on computing work for Claude. When Python or Bash code should run inside a sandboxed container, the fit is the code execution tool. When Claude needs to ask for shell commands in a session whose state carries over from one command to the next, the fit is the bash tool. Viewing text files, making new ones and modifying them falls to a tool that Anthropic defines, the text editor tool.